**Odd bug: after restarting my app, Claude seemed to have lost the first half of the chat, yet nothing errored. I reload only text messages from my database.**

Check whether the reload drops the `compaction` block. On-demand compaction (a Claude API beta, header `compact-2026-09-04`) returns the summary in that signed block, and your application has to send it first in `messages` on every later request. A request without it can go through with no error, but Claude then receives no summary.

On models with preserved thinking, the omission also invalidates the thinking produced since you swapped the block in. Earlier thinking is invalidated as well, unless you resend the full history. Store the block exactly as returned, `signature` included, and restore it at the front.